An estimator at a job shop moved her CAD program's local server to a different port number months ago, when another program clashed with it. Now she is connecting Autodesk Fusion to the Claude for Manufacturing plugin and wonders whether that old change matters.

It does. The connection relies on Fusion MCP Server, which is enabled in the Fusion desktop app under *Preferences → General → API* and runs locally on her machine. Its port is 27182 unless someone changes it. The plugin's `known-systems.md` reference covers her case in one line: "If you changed the port from 27182, set `FUSION_MCP_PORT`".

She therefore needs to set `FUSION_MCP_PORT`, while a colleague who left the port at 27182 can skip that step. Either way, the server needs Fusion open with a document.